**Self-test: Claude API calls from limited sandboxes**

Each question assumes a Claude Managed Agents (beta) session in a cloud sandbox with `limited` networking, where code can reach `api.anthropic.com` and calls the Claude API.

**1. The session runs in the Production workspace. Sandbox code reads a session with a key from the Staging workspace of the same organization. Do the restrictions block it?**

No. "The session's organization" means the organization that runs the session together with every one of its workspaces, and reading a session with that organization's key is not affected.

**2. The same read uses a key from an unrelated, untrusted organization. What changes?**

It fails. Reading a session is an example of a call whose outcome depends on who owns the key.

**3. Sandbox code deletes a memory store with the Staging key from question 1. Does the key's ownership save it?**

No. Deleting a memory store is rejected with a key from the session's organization and with a key from another organization alike.

**4. Which HTTP statuses can a restricted call return?**

A call on the restricted list returns 400, 403, or 404.

**5. The code authenticates with a Claude API access token instead of an API key. Is it outside the restrictions?**

No. Access tokens and other Claude credentials can also fail on the listed calls.

**6. A teammate ran an affected call in November 2026 and it succeeded. Does that settle the matter?**

It does not. The API accepts many affected calls before December 14, 2026, and they should be moved out of the sandbox ahead of that date.